Plain-language queries and regular expressions are both possible ways for Claude 4.5 and later models to locate a tool in a Claude API request's catalog, and the developer picks between them through the tool type. For searches written in natural language, the type is `tool_search_tool_bm25_20251119`, the BM25 variant. For searches written as patterns, such as `get_.*_data`, the type is `tool_search_tool_regex_20251119`, the Regex variant. Both belong to the tool search tool.